`Unknown` and `Other` in the `anthropic` Rust crate silently stop matching a value, variant or error code once it gains a name. The CLAUDE.md of anthropics/anthropic-sdk-rust therefore rules that nothing may be readable only through that arm. For errors it adds that new information comes as a new method, or as a new field of the error's variant, and that an existing kind or variant is never split.